**Seeing what happens next for a plugin submitted to the Claude directory**

To learn the next step for a plugin bundle, read the label beside the plugin's name and then the card beneath it, which describes what comes next. The label can read **Draft**, **Scanning**, **Needs changes**, **In review**, **Approved**, **Published**, **Not live yet**, **Delisted** or **Withdrawn**. Both the label and the card are found by going to the developer portal at claude.ai/directory/manage and opening the plugin from **Submissions**.